A card showing a site and username, with the choices "Allow once," "Enter manually," and "Deny," appears when Claude wants to sign in using credentials you stored. To approve, verify the site and username, pick "Allow once," and complete the passkey confirmation. This is how a saved login behaves under the "Ask every time" permission mode. The saved logins feature is a beta, gradually becoming available to US users on Pro, Max, and Ultra plans.